**Decision guide: URL setup and sign-in choices for a Claude directory connector**

Two steps of the Connectors Directory developer portal (claude.ai/directory/manage) depend on each other: Connection, which is step 1, and Authentication, which is step 6. Settle both together before you begin.

**Do all users reach the same server address?**
- Yes: paste the server's `https://` URL, or choose a custom connector you have already added to Claude.
- No: select **Users connect to different URLs**, then pick **Multiple URLs** or **URL pattern**. Plan for a longer path to publication, since a listing with either option can be published only after it has the **Verified** label.

**Must users sign in?** The **How users authenticate** section has two settings. **Authentication requirement** states whether sign-in is needed, and **Authentication methods** states how it happens. If the server starts without sign-in and only some of its tools need it, choose **Required when the server asks**.

**Should Anthropic hold your OAuth client?** If so, enter the client ID and secret in the Authentication step.

**Do the two answers fit together?**

| Choice in Connection | Not available in Authentication |
|---|---|
| **URL pattern** | Anthropic-held client credentials |
| **Multiple URLs** | A custom connection |

A team that wants Anthropic to hold its OAuth client therefore cannot describe its per-customer addresses with **URL pattern**. A team that depends on a custom connection has to stay away from **Multiple URLs**. A server with a single URL uses neither option, so these two restrictions do not touch it.